The chief technology officer of a regional retailer keeps losing ground to competitors who release new features first. He wonders whether bringing AI agents into his teams' work would change that. Trend 6 of Anthropic's 2026 Agentic Coding Trends Report, titled "Productivity gains reshape software development economics," addresses the question. It forecasts that organizations that intelligently integrate agents into their software development lifecycle will see timeline compression, meaning that projects finish in less time. According to the report, this compression affects two things: which projects are viable, and how quickly companies can respond to market opportunities. The second is the one that concerns him most. The forecast carries a condition, since it applies to organizations that integrate agents intelligently, and it is a prediction about 2026.